Step 3 of the `custom-connector` skill, part of Anthropic's Claude for Manufacturing plugin, is titled "Work the ladder, in order." The ladder is the ranked list of ways to reach a plant system, and Step 3 names them as vendor MCP, community MCP, documented API, database access, Zapier and export. The skill tells Claude to try them in that sequence and states the rule in bold: "Do not build before checking what already exists." Its reason is that most of the time something already does. For the details of each rung, Claude is directed to read `reference/access-ladder.md`.